**Q: We run a static set of runner replicas for Claude Code. What's the procedure for moving them to a newer version?**

A static set of replicas is a fixed fleet, and the upgrade has three steps. Read the changelog entries between the version you run now and the one you're installing. Then install the newer version on the hosts, or rebuild the image if the runners are containers. Finally, restart the runners.

The restart matters because, by default, sessions run the runner's own binary with auto-update turned off, and a host-level update takes effect the next time the runner starts. Restarting is for fixed fleets only; on-demand runners started by a `spawn-runner` hook must not be restarted. Claude Code self-hosted environments are in public beta on Team and Enterprise plans.